Anthropic's 1Password integration for Claude, released in beta on Mac on July 16, 2026, gives Claude the ability to sign in with a user's 1Password logins while it works on a browser task. Anthropic's stated purpose is continuity: a task doesn't stall at a login screen, because the sign-in can draw on a login that the user keeps in 1Password.